A warehouse-inventory assistant runs on laptops, build machines and servers, each configured differently, and its developer can't tell which login a given machine uses for the Claude API.

The Python SDK v2 and TypeScript SDK v1 settle this with a fixed rule. A credential passed in code is the only one used, and the client looks for no other in the environment or on disk. With none passed, the client takes the first of these that is set:

1. `ANTHROPIC_API_KEY`
2. `ANTHROPIC_AUTH_TOKEN`
3. The profile that `ANTHROPIC_PROFILE` names
4. The workload identity federation variables
5. The active profile on disk, which is the one the `active_config` file names, otherwise `default`

On a laptop with both of the first two set, the key wins and the client logs a warning once. The developer who wants the token there can pass `auth_token` (Python) or `authToken` (TypeScript).